# Questions and answers: session transcript retention in the Compliance API

The Claude Compliance API returns session transcripts for Claude Enterprise data. Local sessions run on users' machines, and remote sessions run in the cloud.

**How long does a local session transcript last?**
Six years by default, under Anthropic's control. Organizations with HIPAA readiness enabled have 30 days. When an organization sets a finite custom conversation retention period, transcripts follow it, even if it is shorter than 6 years.

**Will a longer custom period recover expired local transcripts?**
No. Anything that has to be kept past the period must be exported before it expires.

**Do remote transcripts have the same 6-year default?**
No default period exists for them. For remote sessions other than Claude Tag, users control retention by default, and the organization's retention policy also governs sessions that Claude starts from a chat.

**What if a remote transcript must be kept after deletion, as under a legal hold?**
Archive it on ingestion, together with chat, file and artifact content that falls under the same requirement. Deleted content cannot be returned by the API.

**Who controls Claude Tag transcripts?**
The organization does. These cloud sessions have no default period either. They are deleted when a channel is removed, when it is deleted in Slack, or when a Slack workspace is disconnected, and the API cannot return them afterward. Export them as you ingest them if they must be retained.

**Should every transcript be copied just in case?**
No. An archive serves data that must outlive a retention window or a deletion: audit horizons over 6 years, short retention periods, legal holds, Claude Tag transcripts and hard-deletes. Otherwise, rely on direct API retrieval.